**Q: I was planning to pilot Claude with just our keenest team and hand them a list of tasks. Keeping it to one team is cleaner, right?**

Anthropic's Claude adoption roadmap for financial firms advises otherwise on both points. It recommends two or three champion teams, meaning the teams that use the pilot, rather than one. A single team yields one data point. Two or three show whether, for example, time savings and quality gains are repeatable or came from one team's motivation and skill.

The roadmap also says to let teams surface use cases that matter to their function instead of prescribing from above. It suggests choosing teams with a motivated lead who is already experimenting with AI, since those leads are likely to surface the real use cases faster.